A developer whose organization encrypts Claude Platform data with its own key, and who needs tools marked `strict: true`, should select a model outside the Claude Mythos and Claude Fable models. For those models, structured outputs, the feature that `strict: true` belongs to, is turned off in such organizations. Any other model keeps it working, with its at-rest data protected by the organization's key. The restriction comes with customer-managed encryption keys (CMEK).